**Top of the file: what do I `use` for Claude structured outputs in Rust?**

*The compiler can't find `OutputConfig` or `json!`, and I'm tired of guessing paths.*

Two `use` statements handle a program that sends a raw JSON schema for Claude's response to follow. `Client` sits at the root of `anthropic`, the request types are under `types::messages`, and `serde_json` supplies `Value` and the `json` macro:

```rust
use anthropic::{
    Client,
    types::messages::{JsonOutputFormat, MessageCreateParams, MessageParam, Model, OutputConfig},
};
use serde_json::{Value, json};

#[tokio::main]
async fn main() -> anthropic::Result<()> {
    let client = Client::from_env()?;
    // build the format and params, then send the request
    Ok(())
}
```

The program can run under `#[tokio::main]`. Returning `anthropic::Result<()>` from `main` lets you put `?` after SDK calls such as `Client::from_env()`.